Playwright is a plugin listed in the Claude marketplace at claude.com/marketplace/plugins/playwright. It is an MCP server made by Microsoft, and its two stated purposes are browser automation and end-to-end testing. With the plugin's browser tools, Claude can interact with web pages, take screenshots, fill forms and click elements. The listing also says it enables Claude to perform automated browser testing workflows.